**If I hit my claude.ai usage limit in the middle of a Claude Code task, do I have to come back and restart it by hand?**

Not since Claude Code 2.1.234. That release, according to Anthropic's Claude Code changelog, made the tool continue your session automatically when the claude.ai usage limit resets. If you would prefer the session to stay stopped until you return, you can disable the behavior. Open `/config` and switch off the setting labeled "Continue automatically at usage limit". The changelog describes this feature for claude.ai usage limits specifically.